**Q: New here. What does the product-legal plugin keep track of, and am I locked into what I say during setup?**

A: The product-legal plugin in Anthropic's claude-for-legal repository maintains three things: a practice profile (your review framework, risk calibration and escalation matrix), a launch review archive, and a marketing claims log. It acts as product counsel, performing launch reviews, feature risk assessments and marketing claim checks against your company's risk calibration and house framework.

Setup happens through the cold-start interview, which learns how you work and writes the result into a plain-text file that the plugin reads from every time. You aren't locked in: the orientation that the interview shows says "Everything you answer can be changed later."